**By turn 40 of a support chat, Claude's first token arrives noticeably later than on turn 2. Is there a Messages API feature meant for this?**

Message threads are aimed at that pattern. Without a thread, every turn uploads, validates and tokenizes the whole conversation again, and that work grows with the history. A message thread keeps the conversation on the server for a short time, so each later request carries only the new messages. Requests stay small, and time to first token stays lower and steadier as the conversation grows.

The fit is long multi-turn loops, such as a long chat or an agent's tool loop. A thread doesn't shorten the wait in every case, and it changes neither pricing nor rate limits. The feature is in beta and needs the header `message-threads-2026-08-12` on every request.